**One of our teams wants an interactive page that records audio and takes photos. Is that possible in Claude Desktop on 3P?**

Yes, with a live artifact (an interactive page that Claude saves on the device), once an administrator sets this key:

```json
{
  "artifactsDeviceAccessEnabled": true
}
```

The key is off until you set it. It requires Claude Desktop on third-party (3P) 20.3155.0 or later, so update your devices first. Claude Desktop asks the user before a live artifact first uses the camera or the microphone, and the user can change that answer under **Permissions** in the live artifact's **⋯** menu. A live artifact can save what it captures or send it to Claude. On Windows, additional conditions apply to the camera, including a restart of the app after it receives the key.